A museum changed its opening hours, and one entry that its visitor-help agent keeps is now out of date. Fatima, the museum's web developer, wants to read that single entry, correct it, or throw it out if it is no longer useful.

Her agent uses Claude Managed Agents for Amazon Bedrock, whose beta Memory Stores API calls the entry a memory and its container a memory store. A single memory is addressed by two IDs, the store's and the memory's, and one path serves all three actions:

```
GET    /anthropic/v1/memory_stores/{memory_store_id}/memories/{memory_id}
POST   /anthropic/v1/memory_stores/{memory_store_id}/memories/{memory_id}
DELETE /anthropic/v1/memory_stores/{memory_store_id}/memories/{memory_id}
```

GET retrieves the memory, POST updates it, and DELETE deletes it. Fatima reads the memory with GET first. She then sends POST to update the hours, or DELETE if she decides to remove the memory altogether.